With a dozen teams on Amazon's cloud each picking a different AI model, an enterprise architect wants one standard choice and a defensible reason for it. Cox Communications runs primarily on Amazon Web Services (AWS), and the Claude case study dated June 29, 2026 says Claude was its natural default. The team confirmed this with side-by-side comparisons on its own use cases. Eric Pace, who leads Cox's AI Center of Excellence, said, "If you're going to work in AWS, use Anthropic by default." His reasons: "The outputs are more aligned to the business problems we're trying to solve, and they align to our responsible AI principles." For the 128-year-old family business, the case study says, that responsible-AI focus mattered as much as performance.